**A labmate told me the research problem-selection skill in Anthropic's bio-research plugin treats how well you spent your time as the final yardstick. Did she get that right?**

She did. The scientific-problem-selection skill labels "Time well-spent" as the "ultimate measure" among its expected outcomes. It sorts those outcomes into three horizons: immediate, meaning after completing the workflow, then 6-month, then 2-year. Time well-spent appears in the 2-year group, next to published results or strong progress, avoided dead-end projects, and a career aligned with goals. The skill also describes a "Time Paradox," in which scientists typically spend days choosing a problem and years solving it.